While setting up a new laptop, Graham, an IT administrator, copied an old `~/.claude/keybindings.json` from a colleague's dotfiles. One block named a context called `Doctor` and bound a key to `doctor:fix`, and he couldn't find either name among Claude Code's current contexts and actions.

Those entries come from earlier releases. Before Claude Code v2.1.205, a `Doctor` keybinding context and a `doctor:fix` action existed for the `/doctor` diagnostics screen. A context is the part of the app where a block of bindings applies, so that block covered the diagnostics screen on those older versions.

Graham's laptop runs a release later than v2.1.205, so he runs `/keybindings` to open the file and removes the leftover block. Claude Code applies the edit without a restart.